# Design note: roles and seats are separate grants in Claude for Government

Claude for Government describes a person's access with two values, both displayed on the **Account** tab. The *role* covers administration. The *seat tier* covers use of Claude.

## What a role grants

A role defines what someone may manage. Someone whose role is **User** can use Claude and administers nothing. An **Owner** manages the users, seats, and settings of the organization. A **Primary Owner** matches an Owner, with a few additional safeguards on top.

## What a seat tier grants

Two things depend on the seat tier: the quantity of Claude usage a person receives, which the **Usage** tab reports, and the set of Claude models that person is allowed to use.

## Why an owner may have no seat

Administrative access and Claude usage are granted separately. As a result, becoming an owner does not by itself give a person a seat. Someone can be responsible for the organization's seats while holding none, and needs a seat of their own in order to use Claude, just as a User does.

## How seats are handed out

There are two routes. An organization's owner can assign a seat manually, which fits with seats being among the things the Owner role manages. Alternatively, seats can be assigned automatically.

## Reading the two values

To learn whether a person can change the organization's settings, look at **Role**. To learn which models they may use or how much usage they have, look at **Seat tier**. One field does not answer the other's question.